A rate limit in Claude Tag, the Claude app in Slack, means that requests arrived faster than Claude accepts them at that moment. The message either says "That message didn't get through to Claude." or begins "Rate-limited delivering that message". It looks similar to a spend limit but is a different problem, and raising the spend limit doesn't clear it. Wait a few seconds, then send your message again.